While collecting links for an onboarding guide, a technical writer comes across a GitHub repository under Anthropic's name and has to explain in one line what it is for. The repository is anthropics/claude-ai-mcp, and its security policy (SECURITY.md) supplies the description: "This repository is for announcements and community feedback about MCP integration in Claude.ai." MCP stands for Model Context Protocol. The README shows how both purposes work in practice. Announcements appear in the Announcements category of Discussions and cover matters such as protocol changes and deprecations, while feedback arrives through Issues as bug reports and feature requests. His one-line entry can call it the place to follow news on, and give feedback about, MCP integration in Claude.ai.